# Troubleshooting a customer's bucket in Enterprise Frontier Safeguards

These entries cover Claude Platform organizations connecting an Amazon S3 or Google Cloud Storage bucket that a customer holds under Enterprise Frontier Safeguards (EFS).

**The bucket can't be selected for a workspace in the Claude Console.** Selection stays unavailable until **Test setup** passes. Confirm that the customer has run the setup, then run the test.

**The Connect storage dialog box was closed before testing.** Find the bucket, click **Finish setup** next to it, and then click **Test setup**.

**The customer just finished the Cloud Storage setup. Can testing start?** Not yet. Google Cloud Storage grants take time to apply, so wait 10 minutes. The same wait applies if you activate the bucket through the Admin API. The 10-minute wait is a step of the Cloud Storage flow.

**The dialog box has no "Use this storage destination exclusively for one of your customers" checkbox.** Cancel out of the dialog box. Use the Admin API to register the bucket, supplying the customer's user profile ID in `user_profile_id`.

**A Cloud Storage customer granted reviewer access on `<organization ID>/` paths.** For a customer-held Cloud Storage bucket, the folders are one level deeper, at `<organization ID>/<user profile ID>/`. Reviewer access should follow that prefix. So do `safeguards-data/slab/` and `review-responses/`. Anthropic reads the customer's Safety Case responses from the latter.

**The customer hit an error in the Google Cloud steps and asks whom to tell.** They bring it to you. Their part is limited to the Google Cloud steps, run with the Terraform file and commands you gave them, and everything else in the setup is your responsibility.